**I set `setting_sources=["project"]` in the Python Agent SDK, and now my CLAUDE.local.md and the CLAUDE.md in my home folder seem to be ignored. What did I miss?**

Each of those instruction files belongs to a different setting source, and your list names neither. The Claude Agent SDK loads `<cwd>/CLAUDE.local.md`, along with any `CLAUDE.local.md` in parent directories, when the list includes `"local"`. The user-level `~/.claude/CLAUDE.md` and the user rules in `~/.claude/rules/*.md` load when it includes `"user"`. Add both values:

```python
from claude_agent_sdk import ClaudeAgentOptions

options = ClaudeAgentOptions(setting_sources=["user", "project", "local"])
```

That list is equivalent to omitting the option entirely. In TypeScript the option is spelled `settingSources` and takes the same values. `<cwd>` is the directory given in the `cwd` option, or the process's current directory if unset.